Before an app can make Zoom API calls for a particular person, that person has to approve it. The process begins with a click on "Connect to Zoom", after which the app sends the user to Zoom's authorization URL to grant permission. Zoom then returns the user to the app's callback carrying a code. The app swaps the code for an access token, calls the API with it, and refreshes the token on expiry. The Authentication Guide in the Zoom plugin for Claude lays out these seven steps as the User OAuth 2.0 flow.